Start from the shape of the claim when writing a Claude Platform Workload Identity Federation rule. A top-level claim that must equal one string fits the static `claims` map, and static matchers are the preferred choice whenever they can state the constraint. An expression acts as a security boundary, so one that is `true` for too many inputs widens access beyond what you meant. Nested, numeric, boolean, list and map claims do need an expression, written in Common Expression Language (CEL) in the `condition` matcher.